# Briefing: where invention screens are stored and who may see them

**Subject.** This briefing covers file handling and confidentiality in `invention-intake`, the invention disclosure screening skill of the ip-legal plugin in Anthropic's claude-for-legal repository.

**The matter workspace setting.** A matter workspace keeps context and outputs for one matter in its own folder. The skill checks the `## Matter workspaces` heading in the practice-level CLAUDE.md. For in-house users the default value of `Enabled` is `✗`, in which case practice-level context applies and the matter machinery stays invisible.

**When workspaces are on.** If no matter is active, Claude is told to ask which matter the work is for. The user either runs `/ip-legal:matter-workspace switch <slug>` or says `practice-level`. For an active matter, the skill loads `matter.md` for matter-specific context and overrides, and it writes to this location:

```
~/.claude/plugins/config/claude-for-legal/ip-legal/matters/<matter-slug>/
```

Files belonging to a different matter are off limits unless `Cross-matter context` is `on`.

**The written product.** The output is an invention screen memo with a work-product header applied according to the user's role. With no active matter, the memo is saved in the practice outputs folder. The run ends with a five-branch decision tree: prior-art search, inventor follow-up, specialist review, decline plus a thank-you, or the trade-secret route. A non-lawyer gate is added when the user's role is non-lawyer.

**Confidentiality.** The skill observes that invention disclosures are particularly common candidates for **clean-team** or **heightened** confidentiality at the time a matter is opened. Whatever marking `matter.md` carries is to be respected. The skill also instructs: "do not summarize, quote, or reference it outside privileged channels," where "it" is the invention content.